Stereo audio from Zoom RTMS requires Opus, codec value 4; the other codecs, L16/PCM (1), G.711 (2) and G.722 (3), do not support it. Stereo itself is channel value 2 and mono is 1. Four sample rates are available, coded 0 for 8kHz, 1 for 16kHz, 2 for 32kHz and 3 for 48kHz. Audio can arrive mixed (data option 1) or multi-stream (2), and 20ms is the recommended send rate. These choices make up the RTMS audio options table in the Zoom plugin's media-types reference for Claude.